A second attach of the same Claude Tag Bundle to the same Slack channel or workspace returns `200` with the existing Bundle target, the record of that attachment. A second detach returns `404`. If the Bundle is detached and then attached again, the target ID is the same as before. These responses come from the Claude Tag API, a beta that only Claude Enterprise organizations can use.